**Code review: a release script meant to run inside a Cowork task**

The script below was written for Claude to run in a Cowork task on the author's computer, where shell commands execute in a virtual machine (VM). The task can reach GitHub and the package registries, and the network setting is neither **Any website** (individual plans) nor **All domains** (Team and Enterprise), the two choices that lift the download-only limits.

```bash
git clone git@github.com:example-org/example-repo.git
cd example-repo
npm audit
git push
npm publish
```

**The clone.** SSH remotes are blocked, and `git` will only report a closed connection, with no reason given. Use `https://github.com/example-org/example-repo.git`, since `git clone`, `git fetch` and `git pull` work over HTTPS. If the repository uses Git LFS, expect an equally unexplained `Authorization error`, because Git LFS is blocked too.

**The audit.** No change is needed. Package installs and `npm audit` work against the download-only registries, which are `registry.npmjs.org`, `registry.yarnpkg.com` and `crates.io`.

**The push.** Over HTTPS it fails with:

```text
remote: Cowork blocked this request: only git clone, git fetch and plain downloads from GitHub work here, not git push, other uploads or Git LFS. To push or upload, use a terminal on your own computer.
```

**The publish.** Publish commands get "Package registries are download-only inside Cowork: publishing, unpublishing and account changes are blocked. Run those commands in a terminal on your own computer." From npm you will see just `403 Package registry is download-only`.

**Requested changes.** Switch the clone to HTTPS, remove the last two lines, and run them yourself in a terminal on your own computer. Don't count these blocks as the sole protection for data in the VM either, as they aren't a security boundary.